Three weeks pass between the day a Model Context Protocol (MCP) proposal appears on a published Core Maintainer meeting agenda and the day voting on it ends. Two of those weeks come before the meeting, and the rest is the vote on acceptance, which runs for 7 calendar days following the presentation. This three-week span, from agenda to end of vote, is the length of a formal review for an MCP proposal, known as a SEP.